**Q: My server offers the MCP Events extension and I'm connected, yet the Inspector TUI has no Events tab. What am I missing?**

Check the protocol era. Besides server support, the Events tab in the MCP Inspector's terminal interface needs a modern-era connection, because the Events extension exists only on the 2026-07-28 protocol and later. Set this on the server's entry:

```json
"protocolEra": "modern"
```

With a modern-era connection to a server that offers the extension, press `e` to open Events. The tab lists the server's event types, lets you subscribe by poll or push, and shows each subscription's status and occurrence log. Note that `e` edits roots instead while the Info pane is focused.